Tomasz is filling in the connection form of his company's internal HTTP tool so that analysts can pull conversation histories from a Claude Managed Agents deployment. The form asks how the credential should be attached to each request, and he is unsure what to choose.

For the List Events endpoint (`GET /v1/sessions/{session_id}/events`, in beta) on the Claude API at `api.anthropic.com`, the API key can be sent as a bearer token. That means an `Authorization` header whose value is the word `Bearer`, a space, and the key:

```bash
curl https://api.anthropic.com/v1/sessions/$SESSION_ID/events \
    -H 'anthropic-version: 2026-10-21' \
    -H 'anthropic-beta: managed-agents-2026-04-01' \
    -H "Authorization: Bearer $ANTHROPIC_API_KEY"
```

This form of authentication applies to the Claude API host. The same request on Claude Platform on AWS is signed with AWS SigV4, and on Google Cloud (Anthropic managed) it carries a Google access token.